**Returning an agent to service after an investigation**

Once an investigation is over, confirm first that the agent's `status.type` is `paused` rather than `pausing`. Lifting the pause too soon on a self-hosted Claude Managed Agents server risks the agent replying to an old message, or a worker executing an open tool call that no client message prompted. The SDK and the `ant` CLI have no method for pausing an agent, so both directions use plain HTTP. This request goes to the `unpause` route, and the agent comes back as `active`:

```bash
curl "$ANTHROPIC_BASE_URL/v1/agents/agent_local_011CYm1BLqPXpQRk5khsSXrs/unpause" \
  -sS --fail-with-body -X POST \
  -H "x-api-key: $ANTHROPIC_API_KEY" \
  -H "anthropic-version: 2026-10-21" \
  -H "anthropic-beta: managed-agents-2026-04-01"
```